**`betaZodTool()` and `betaTool()` since `@anthropic-ai/sdk` 0.136.0**

`betaZodTool()` and `betaTool()` are the TypeScript helpers that define tools for the Claude SDK's beta tool runner. From version 0.136.0 of `@anthropic-ai/sdk` onward, both accept `eager_input_streaming` as an option, which makes the Claude API stream that tool's input unbuffered on streamed requests. Earlier releases lack the option, so the field is added by spreading the helper's result into a new object:

```typescript
// @anthropic-ai/sdk older than 0.136.0
const tool = { ...betaZodTool({...}), eager_input_streaming: true }
```